`mcpResourceToContent(resource)` makes a Model Context Protocol (MCP) resource usable as an element of a message's `content` array, so Claude reads it inline. It is a beta helper of the Anthropic TypeScript SDK, imported from `@anthropic-ai/sdk/helpers/beta/mcp`, and it throws `UnsupportedMCPValueError` on values that the Claude API doesn't support, an unsupported MIME type among them.

```typescript
const resource = await mcpClient.readResource({ uri: "file:///path/to/doc.txt" });
await anthropic.beta.messages.create({
  model: "claude-opus-5-6",
  max_tokens: 1024,
  messages: [
    {
      role: "user",
      content: [
        mcpResourceToContent(resource),
        { type: "text", text: "Summarize this document" }
      ]
    }
  ]
});
```